**Briefing: the Kiwi.com connector for Claude**

Kiwi.com is a connector listed in the Claude marketplace, at claude.com/marketplace/plugins/kiwi-com, under the tagline "Search flights in Claude." A connector is an add-on that gives Claude tools, meaning named actions that Claude can use. According to its listing, this one "brings flight search directly into Claude." The listing also refers to it by the shorter name "the Kiwi connector."

**Where it works**

Two products are named as compatible: Claude and Claude Desktop. The marketplace page carries an "Add to Claude" link, which opens in a new tab.

**What kinds of search it supports**

The listing describes the connector's coverage along four dimensions of a trip:

- **Trip type:** Both one-way and round-trip searches are supported.
- **Timing:** A search can use flexible dates.
- **Party size:** A search can cover multiple passengers.
- **Cabin:** All cabin classes are supported.

**Which tools it provides**

The Kiwi.com connector comes with two tools, and their identifiers are written in lowercase with hyphens:

1. `search-flight`
2. `feedback-to-devs`

The first name matches the connector's stated purpose of searching for flights. The marketplace entry lists both tools by name only.

**Summary of the listing**

Kiwi.com's entry describes a flight search connector for Claude and Claude Desktop. It has two tools, `search-flight` and `feedback-to-devs`, and it handles one-way or round-trip journeys with flexible dates, more than one traveler and any cabin class.